Activity Feed pages in the Compliance API list activities newest first, and activity ID breaks ties between equal `created_at` values. Catching up to real time uses three names. `before_id` walks the pages forward, `has_more` turns `false` on the final response, and the `first_id` of that final response becomes the new cursor. At that point the integration has reached the present.